A 307 redirect sends a form's contents on to the next address, which makes it the wrong response for the form that lets a logged-in user add Sign in with Claude (beta) to their account. Respond with status 302 or 303 instead. Check your Content Security Policy too: if it has a `form-action` directive, add `https://auth.claude.com` to that directive.